**`ip_allowlist_range_too_broad`**

`ip_allowlist_range_too_broad` is an error with HTTP status 400 in the Claude API's beta IP Allowlist, which manages an organization's list of IP ranges. It means that a range the request adds is broader than the API accepts.

```
BetaIPAllowlistRangeTooBroadErrorDetails
  error_code: "ip_allowlist_range_too_broad"
  ip_range: string
  min_prefix_length: number
```

In these details, `ip_range` is the range, normalized, and `min_prefix_length` is the shortest prefix accepted for the range's IP version.